Oleg designs an AI concierge for a hotel group and can't decide whether the lead agent should handle every guest conversation itself or pass guests along to the spa and dining agents.

Anthropic's guide "Building Effective AI Agents" lists three implementation variations of hierarchical multi-agent systems, in which a supervisor agent directs specialists. They differ in how they balance coordination overhead against response quality:

- Full orchestration systems keep complete supervisory control over user interactions and task execution.
- Routing-focused implementations specialize in delegation decisions and may hand user communication to specialist agents.
- Hybrid coordination approaches involve supervisors selectively, based on task complexity.

If Oleg wants the lead agent in every exchange, that is full orchestration. Letting the dining agent speak to guests directly fits a routing-focused design, and bringing in the supervisor only for complicated requests is the hybrid approach.